A Claude Managed Agents session pauses on reaching the budget set for it, and an application can learn of that pause without polling. The notification arrives no more than once per budget value; setting a different budget makes it able to fire again. The webhook event to subscribe to for this, part of the Managed Agents beta, is `session.budget_reached`.